Two requests come from the owner of a furniture repair business: look up a customer's order now and then, and copy years of past orders out of the same system. The build-connector skill in Anthropic's Small Business plugin weighs these differently when the route is Zapier. Its discovery file calls Zapier a good fit when the need is a lookup or an action on demand, the volume is low, or the alternative is a fragile custom build. It calls Zapier a poor fit for pulling large volumes of historical data, or anywhere a per-task cost would add up, because Zapier bills per task. Before committing, Claude checks `zapier.com/pricing.md` for plan tiers and how tasks are billed, and the estimate goes in front of the owner. The occasional lookup fits; the bulk copy does not.